**Finding out whether the first exchange arrived**

A timeout leaves your back end unsure whether `auth.claude.com` ever received the authorization code. Sending the same code once more is safe and helps answer the question. Success, possible until the code expires after 5 minutes, means that the first try didn't arrive. A first try that did arrive has used the code, so the second changes nothing and comes back with `invalid_grant`. This behavior applies to the code exchange in Linked billing (Claude Platform OAuth, beta).